The legal-response skill is part of the Legal Productivity Plugin, which Anthropic publishes in its GitHub repository anthropics/knowledge-work-plugins. It generates a response to a common legal inquiry from configured templates, and it has built-in escalation checks for situations that should not receive a templated reply. It is invoked like this:

```
/legal-response [inquiry-type]
```

The skill states that it assists with legal workflows but does not provide legal advice. It adds that qualified legal professionals should review generated responses before they are sent, especially for regulated communications.